**Anthropic's Swift package: handing off to Claude**

Anthropic's Swift package for Apple's Foundation Models framework, announced on June 8, 2026, lets developers hand a request off to Claude when it calls for multi-step reasoning, code generation and more. Claude's response can then be streamed back into the same view of the app. The Foundation Models framework is Apple's means of accessing models natively from Swift, including Apple's on-device models.